**How to question an inventor about public disclosure**

When Claude runs `/ip-legal:invention-intake`, a first-pass invention screen in the ip-legal plugin of Anthropic's claude-for-legal repository, Screen 4 establishes whether the invention has been disclosed, sold, offered for sale or publicly used. The skill ranks this as its most time-sensitive check: one answer may kill patentability outright, and another may reveal a clock that cannot be stopped. The skill has Claude ask specifically about six kinds of event.

1. **Papers.** Ask about submissions to journals or conferences. Submission is not publication, but check the journal's policy and find out whether preprints were posted.
2. **Talks.** Cover conferences, meetups and internal company events that were open to non-employees.
3. **Posts.** Include public repos, blogs, social media and forums.
4. **Releases.** A product release matters even when it was a limited beta.
5. **Sales activity.** Ask for quotes, responses to requests for proposal (RFPs) and offers for sale.
6. **Investors and board members.** Ask whether anyone in these groups who was not under a nondisclosure agreement (NDA) heard about the invention.

The fifth item connects to the on-sale bar. The skill explains that this bar catches offers to sell a product embodying the invention, not only completed sales, and that an RFP response describing the invention can trigger it.

Next, sort out the answers that involve confidentiality. Customer demonstrations under NDA, beta releases to named parties under NDA, internal use and unsubmitted drafts are usually not "public" for § 102 purposes, though the skill says the outcome depends on the facts. An NDA does not close the matter. Whenever a customer or other external party received the disclosure, Claude flags the specifics so that the prosecution team can assess them.